Shutting down the servers is the final step in stopping an old self-hosted Claude Managed Agents release on Kubernetes. You scale their Deployment to zero replicas and wait up to 90 seconds for the pods to be deleted. A lookup beforehand finds the Deployment's name.

```bash
server=$(kubectl -n cma-server get deployment -l anthropic.com/role=server -o jsonpath='{.items[*].metadata.name}')
echo "$server"
# After sessions finish and the dispatcher and sandbox pods are stopped:
kubectl -n cma-server scale deployment/$server --replicas=0
kubectl -n cma-server wait --for=delete pod -l anthropic.com/role=server --timeout=90s
```

When the lookup prints nothing, confirm which cluster `kubectl` targets. It matches on the label `anthropic.com/role=server`.